A yoga instructor who sells online classes keeps her sales funnels, her student list, her courses and her shop in ClickFunnels. She wants to ask questions about that data and make changes to it by typing plain requests instead of clicking through menus.

The ClickFunnels connector, listed in the Claude marketplace, is built for this. It connects Claude to a ClickFunnels account so that the user can view, create and update funnels, contacts, courses and store data conversationally. The instructor selects "Add to Claude" on the listing and connects her account, which must have team admin access. After that, she can ask Claude to show a contact, create a record or update a course in an ordinary conversation.